Imagine an IAM role that has been granted `aws-external-anthropic:CreateInference` on its workspace, yet its calls to Claude Platform on AWS come back as 403 `permission_error` citing an STS action. The inference permission alone does not cover API access, because two STS permissions are needed as well. The error message identifies which IAM principal to fix. That principal should receive the pair together: `sts:GetWebIdentityToken` and `sts:TagGetWebIdentityToken`.